A log that labels lines `[text]` and `[thinking]` by block type may file Claude's remarks ahead of a tool call under either label. This applies to agents on the Claude API that combine thinking with tools, such as Anthropic's inventory agent on `claude-opus-5-6`. A note like "I'll start with the product record." can print as text. The same kind of pre-call note prints as thinking when it is a progress update.